A two-person team behind a crossword app has idle servers and wonders whether its puzzle-checking agent should run commands there. They want the full list of costs first.

In Claude Managed Agents (beta), that arrangement is a self-hosted sandbox: a worker program on your infrastructure carries out the bash and file tool calls. It costs something in two ways.

First, you become operator of the worker hosts. You harden the sandbox image, control network egress, isolate sessions, and store and rotate the environment key (on Claude Platform on AWS and Claude Models on Google Cloud (Anthropic managed), platform credentials replace that key).

Second, you lose these cloud environment features:

* `file` and `github_repository` session resources
* repository skill discovery
* environment variable credentials in vaults
* preinstalled runtimes and packages

Self-hosting is for tools that must run on infrastructure you control. Otherwise the default cloud environment fits and leaves nothing to operate.